**If an automatic check already passes, does it matter what anyone attests? I'd like to skip attestation logic for those controls in our Compliance API Security posture integration.**

It matters for one value. A Completed or Accepted risk attestation in effect changes nothing: the control keeps the check's own `status` (`passed`, `matches_profile` or `exceeds_baseline`) and is rated `passed`. Completed is never shown in `attestation`, and the accepted risk is `null` while the check passes on the accepted value.

A Failed attestation in effect is different. It overrides the passing check, so both `status` and `rating` become `failed`. The response never shows that attestation either, so you see `failed` beside a `null` `attestation`. Take the result from `rating` rather than assuming that a passing check means a passing control.